**No test report, only an early-stop message**

You start a program that lets Claude run a package's tests in the background through the Claude Messages API. The expected output is a report of passed and failed tests, yet the loop quits before any report arrives. One cause to check is the stop reason `max_tokens`, which is among the values that cut an async tool loop short. Raise the loop's `max_tokens` value and try again. The handling belongs in your own code, since the SDK's tool runner doesn't support async tools and your loop calls the API itself.